**Q: Zero data retention: where does JetBrains stand?**

JetBrains would prefer it, but CTO Vladislav Tankov accepts retention on one condition. In Anthropic's August 13, 2026 interview about Claude Fable 5, he said it was no secret that the company would prefer zero data retention, meaning no data kept by the provider. He also said he saw no other way for Anthropic to understand what was asked and where a classifier, the safeguard that flags cases, may have worked incorrectly. His condition is that reviews are only to investigate the most serious flagged cases. On those terms he called it "a fair tradeoff for access to frontier intelligence" that lets his team do their best work.